Yoodli builds its product around real-time roleplay conversations with AI personas, so latency, the delay before a response arrives, matters to it. CTO Derek Sessions and his team found that conversational intelligence mattered even more. Their reason was the audience: experienced professionals stop taking the exercise seriously if a persona drifts out of character, raises unrealistic objections or gives generic answers.